A tool call streamed from the Claude API does not arrive in one piece, and neither does a passage of text. Each is a content block that is announced, filled in chunk by chunk, and then closed. The announcement that a text or `tool_use` block is starting has the type `content_block_start`. Every token or chunk of new content travels in a `content_block_delta`. Completion of the block is signaled by `content_block_stop`. In the Python SDK, with `client` as the SDK client:

```python
with client.messages.stream(
    model="claude-opus-5-6",
    max_tokens=64000,
    messages=[{"role": "user", "content": "Explain tides"}]
) as stream:
    for event in stream:
        if event.type == "content_block_start":
            print("opened:", event.content_block.type)
        elif event.type == "content_block_delta":
            print("chunk:", event.delta.type)
        elif event.type == "content_block_stop":
            print("closed")
```